**Token counting accepted my image, so why did the Messages API reject it?**

*I've been treating a successful call to the Claude API's Token counting endpoint as validation. If it returns a number, I assumed that the real request would go through.*

A successful count makes no such promise. The Token counting endpoint works out an estimated token cost from the image's dimensions, and it does so without processing the image fully. The Messages API has request limits that the image must still meet when you send it, and getting a count back doesn't show that it meets them. The same image can therefore pass counting and fail at send time, so keep handling for rejections on the Messages call itself.